Switching platforms does not change the release status of Claude Managed Agents. It is in beta on Claude Models on Google Cloud (Anthropic managed), on Claude Platform on AWS, on Amazon Bedrock and on the Claude API, which together make up its supported platforms. The beta header for the feature is `managed-agents-2026-04-01`.